Zoom Realtime Media Streams (RTMS) delivers its two text media types, transcript and chat, as JSON text. According to the `zoom-rtms` skill in the partner-built Zoom plugin for Claude, transcripts suit meeting notes, search, and compliance. Chat data suits archiving and sentiment analysis. Both are received live by the developer's backend.